Tomás owns a landscaping company and has found every difference between his books and his bank statement, but he can't remember which items get added to which side.

The reconciliation skill in Anthropic's finance plugin (anthropics/knowledge-work-plugins) gives a standard bank reconciliation format, where GL means general ledger:

```
Balance per bank statement:         $XX,XXX
Add: Deposits in transit            $X,XXX
Less: Outstanding checks           ($X,XXX)
Add/Less: Bank errors               $X,XXX
Adjusted bank balance:              $XX,XXX

Balance per general ledger:         $XX,XXX
Add: Interest/credits not recorded  $X,XXX
Less: Bank fees not recorded       ($X,XXX)
Add/Less: GL errors                 $X,XXX
Adjusted GL balance:                $XX,XXX

Difference:                         $0.00
```

Deposits in transit, outstanding checks and bank errors adjust the bank's figure. Unrecorded interest or credits, unrecorded bank fees and GL errors adjust the ledger's figure. Tomás places each item on its side, and the difference between the two adjusted balances should be $0.00.